# Troubleshooting the Claude Agent SDK Excel Demo setup

This entry covers setup questions for Anthropic's Excel Demo, the Electron spreadsheet app powered by Claude and intended only for local development.

**The application asks for an API key when it first opens.** That is one of the two supported ways to configure it. The demo takes its key from the `ANTHROPIC_API_KEY` environment variable, or it prompts on first run. If you have no key yet, get one at console.anthropic.com.

**Dependencies will not install, or the app will not start.** Confirm your runtime first. The demo requires either Node.js 18+ or Bun.

**A Python example will not run.** The examples need Python 3.9+ and their own environment. From the `excel-demo` folder, go through the setup in order:

```bash
cd agent
python -m venv .venv
source .venv/bin/activate  # On Windows: .venv\Scripts\activate
pip install -r requirements.txt
```

Windows users should check that they used the Windows activation command shown in the comment.

**You are unsure whether LibreOffice is needed.** It is an optional prerequisite. Its purpose in the demo is formula recalculation, so install it if you want that.

**The problem remains.** The demo is MIT-licensed sample code provided as-is, and help is divided by topic:

- A problem with the demo itself goes to GitHub Issues at github.com/anthropics/sdk-demos/issues.
- A question about the API goes to Anthropic Support at support.anthropic.com.
- An issue with the Claude Agent SDK is directed to the SDK documentation.